Hand-written examples are the third input source in the `/claude-api build-eval` workflow for Claude-powered applications. The developer is asked for five to ten examples off the top of their head. These usually skew toward what is salient to the developer and away from what is frequent. Because of that skew, the workflow treats them as a seed for the eval set and does not let them make up the whole set.